Tool-call tracing with OpenTelemetry in a Claude Managed Agents (beta) self-hosted sandbox is a job of the SDK environment worker, the component that executes tools on your infrastructure. The Python, TypeScript and Go workers emit tool spans in their own process, provided that a tracer provider is registered there and the sandbox can reach your backend. The API emits no tool spans for tools that a self-hosted sandbox runs, so the worker process is the one to instrument.